**The `failed` result is a notice, not a kill switch**

In async tool use on the Claude API, the `failed` result is a `tool_result` that informs Claude a running call is over. It has no effect on the process, job or worker that the call started. When a user cancels or the application's process shuts down, the developer therefore stops that work in application code as a separate step. The `failed` result goes into `messages` whenever the application can no longer send the call's real outcome. If the real outcome can still be delivered, the application sends that instead.